# Missed Transfer Messages in Zoom Video SDK Waiting Rooms

A custom waiting room built on the Zoom Video SDK for web involves two sessions. A customer first joins a waiting session and is later moved to a main session once Admit is clicked. The web troubleshooting guide in the partner-built Zoom plugin, part of the `anthropics/knowledge-work-plugins` repository on GitHub, lists several pitfalls that came up in production-style transfers of this kind. One of them is the "missed" transfer message.

## The symptom

Admit is clicked, but the customer does not transfer to the main session.

## The cause

In this flow the instruction to move is sent as a message over the SDK's command channel. The guide explains that the command channel does not replay history. A customer who was not yet fully in the waiting session when the message went out never sees it, and completing the join afterwards does not bring it back. The failure is therefore a race between two events: the customer finishing the join and the Admit click.

## The remedy

The guide's fix takes the dependence off a single, well-timed message, and it has two parts.

1. Keep the transfer state on the backend, and allow the customer to fetch the transfer details after join.
2. Consider a one-time transfer lookup at the moment the customer joins the waiting session. The guide describes this lookup as a race guard, meaning a check that covers the case where Admit was clicked before the customer was ready to receive the message.

The first item is stated as the fix, while the second is offered as something to consider. The two fit together: the stored state gives the customer's client something to ask for, and the lookup on join gives it a fixed point at which to ask.